**Code review: a Python cost tracker for server-side fallback**

The change under review records token usage for Claude API calls that use server-side fallback, the beta feature (header `server-side-fallback-2026-07-01`) that retries refused requests on another model. It works on the response's parsed JSON. `record` is the application's own logging function.

```python
usage = response["usage"]
record(requested_model, usage["input_tokens"], usage["output_tokens"])
```

**Comment 1: tokens attributed to the wrong model.** After a fallback, these top-level counts belong to the model that answered. Every attempt is priced at the rates of the model that ran it, with no surcharge for fallback, so the tracker needs the model for each attempt:

```python
for attempt in response["usage"]["iterations"]:
    record(
        attempt["type"],
        attempt["model"],
        attempt["input_tokens"],
        attempt["output_tokens"],
        attempt["cache_read_input_tokens"],
        attempt["cache_creation_input_tokens"],
    )
```

As a test fixture, use a declined `"message"` entry for `claude-fable-5` with 535 input and 0 output tokens, then a `"fallback_message"` entry with 412 input and 264 output tokens, which the top-level `usage` repeats.

**Comment 2: a logged row is not a charge.** A declined attempt shows its token counts even when it is free. Store the refusal category too, taken from `trigger.category` on the `fallback` block following that attempt, so that a later step can decide whether to price the row.

**Comment 3: keep both cache fields.** Fallback credit, which the API grants without any request from the caller, surfaces on the fallback attempt's entry as cache reads replacing cache writes. Dropping those fields would hide it. Do not assert that it is positive: zero is valid, and a turn served by sticky routing, where the first model is skipped, gets no credit.